Turning a top-down mandate into concrete product choices fell to every team and employee at monday.com, who also had to build their own agents. The goal was to change monday from a work management tool into somewhere people and AI agents get work done together. The team that set out on this reimagining was that of Orly Stern Izhaki, monday.com's VP of Product, AI Works Platform, who argued in claude.com's August 2026 article that adopting AI features differs from becoming an AI company.